Marcus drafts product descriptions in Claude for Work, and one reply misses the tone badly. His cursor hovers over the small thumbs-down icon. He has heard that his company's chats stay out of model training and wonders whether clicking changes that.

It can. Claude for Work is one of Anthropic's commercial products, where inputs and outputs are not used for training by default. Explicitly reporting feedback or a bug to Anthropic is an exception to that default, and the thumbs up/down feedback button is an example of such a report. Once a user reports this way, or otherwise chooses to allow Anthropic to use their data, Anthropic may use their chats and coding sessions to train its models.

If Marcus is comfortable with that, he can click the button. If he wants this chat to stay under the default, he can skip the rating and ask Claude to rewrite the description.